**Which package managers can a Managed Agents cloud environment use, and can I lock versions? I've only seen pip examples.**

The `packages` field of a cloud environment in Claude Managed Agents (beta) supports six managers, and you can pin specific versions. The way a version is written varies by manager:

| Field | Installs | Example entry |
| --- | --- | --- |
| `apt` | System packages through apt-get | `"graphviz"` |
| `cargo` | Rust | `"hyperfine@1.18.0"` |
| `gem` | Ruby | `"rails:7.1.0"` |
| `go` | Go modules | `"golang.org/x/tools/cmd/goimports@latest"` |
| `npm` | Node.js | `"express@4.18.0"` |
| `pip` | Python | `"sqlalchemy==2.0.30"` |

Watch the separators: the cargo and npm pins use `@`, the gem pin uses a colon, and the pip pin uses `==`.